**A 400 after `pause_turn` with the advisor dropped**

Suppose a Claude API turn ends in `pause_turn`, or has `tool_use` in the same turn as a consultation of the advisor model, and the follow-up request fails with a 400. One cause to check is the `tools` list. If the follow-up omits the advisor tool while its call is still pending, the API rejects it. Resend with the advisor tool definition included and the `advisor-tool-2026-03-01` beta enabled.